A regional manager oversees a dozen branches. Her staff spend long stretches on fixed-format paperwork, and tellers often call head office to ask what a rule says. Anthropic's guide "Claude for the financial industry" covers her case under retail and commercial banking, where it says teams spend the majority of their time on documents that follow standard formats.

According to Anthropic, Claude can reduce turnaround times for underwriting and improve coverage ratios in this sector. The guide's use cases, which it calls illustrative rather than exhaustive, are branch P&L (profit and loss) reporting, branch policy and procedure lookup for frontline staff, and deal origination pitches. Two of these line up with her complaints directly: P&L reporting addresses the recurring paperwork, and policy and procedure lookup addresses the tellers' questions.